Some processes require backtracking or iteration, and some need their agents to collaborate instead of handing work from one to the next. Others include so few stages that one agent can accomplish them effectively alone. For any of these, the chapter on common architecture patterns in Anthropic's "Building Effective AI Agents" guide advises against using a sequential workflow, the pattern with predetermined control flow and defined execution paths.